A cloud environment in Claude Code is a saved configuration for cloud sessions. It controls what network access Claude has during a session and what runs when a session starts. How you get the first one after connecting GitHub depends on your plan. Pro, Max, and Ultra users receive an environment named **Default** automatically. On Team and Enterprise, claude.ai/code creates **Default** in some organizations. Others see a **Create your first cloud environment** form, where keeping the prefilled name and network access and clicking **Create & finish** creates it.